**Which connected tool drives the bill?**

Yuki, a backend developer, connected Claude Code to several MCP servers, which supply external tools. One is a database helper she configured herself. She suspects that its results make requests expensive, and she has been disabling servers one at a time to test the idea.

Two attributes on Claude Code's OpenTelemetry cost counter, `claude_code.cost.usage`, offer a direct view. `mcp_server.name` is the MCP server whose tool result the request consumed, and `mcp_tool.name` is the tool. Both are absent when the request consumed no MCP tool result.

Built-in, claude.ai-proxied, and official-registry names appear verbatim. User-configured names, like her helper's, can be replaced with `"custom"`. Yuki gets the real server and tool names by setting:

```bash
export OTEL_LOG_TOOL_DETAILS=1
```